**Is structured outputs an Opus-and-Sonnet-only feature?**

*I assumed schema-constrained JSON was limited to those two families. We'd like to try it on Haiku, and maybe Fable or Mythos.*

It reaches beyond Opus and Sonnet. Claude structured outputs supports models in all three of the families that you mention:

- **Haiku:** `claude-haiku-4-5-20251001` and `claude-haiku-5-5`
- **Fable:** `claude-fable-5`, `claude-fable-5-1`, and `claude-fable-5-2`
- **Mythos:** `claude-mythos-preview`, `claude-mythos-5`, `claude-mythos-5-1`, and `claude-mythos-5-2`

Copy the model IDs exactly. The ID for Haiku 4.5 carries the date suffix `20251001`, while `claude-haiku-5-5` and the Fable and Mythos IDs have no date. When you troubleshoot, keep in mind that some causes of structured outputs problems differ on Claude 5.5 and earlier models.